**I'd be nervous about reporting someone in person at Code with Claude. Would they find out it was me, or would I have to face them?**

According to the Code with Claude Code of Conduct, neither would happen. You will not be asked to confront anyone, and staff will not disclose your identity to the individual involved or to other attendees. When taking a personal report, staff ensure that you are safe and cannot be overheard, and they ask what happened once you are safe. They may involve other conference staff so that the report is handled properly. You are also welcome to bring someone with you for support.